The Unreal Meeting SDK skill is part of the partner-built Zoom plugin, a Claude plugin kept in Anthropic's knowledge-work-plugins GitHub repository for planning, building and debugging Zoom integrations. Its high-level scenarios file lists three ways of using the Zoom Meeting SDK from Unreal. The first is a virtual event experience, the second is industrial remote collaboration, and the third is a training/education simulation.